A city's bike-share operator runs two jobs on Claude Opus 4.7 at $5 / $25 per million tokens (input / output): tagging rider feedback and drafting station reports. The developer wants cheaper models but worries about losing room for long logs.

Two current models keep the room. Claude Sonnet 5.6 and Claude Haiku 5.5 both have a 1M-token context window, a 128K max output on the synchronous Messages API, and a default effort of `medium` on the Claude API. Claude Sonnet 5.6 costs $2 / $10 per million tokens, has always-on adaptive thinking, and has an October 2026 reliable knowledge cutoff. Claude Haiku 5.5 costs from $0.10 / $0.50, has adaptive thinking, and has a June 2026 cutoff. Adaptive thinking lets the model decide how much to think, steered by effort. The Haiku figure is a starting price, so the full price list matters when budgeting.